The platform's base URL without the workspace, combined with the platform's own credentials, is one way to read the Compliance API Activity Feed or call the Safety Cases API. No Compliance Access Key is provisioned on this route, and no Admin API key either, because the organization doesn't create them. These instructions belong to organizations on Claude Models on Google Cloud (Anthropic managed).